Felix is the agent orchestrator that Rogo, an AI platform for finance, uses for end-to-end financial workflows. It takes on multi-step assignments such as building decks, financial models, and documents from start to finish. Anthropic models are available through Felix, and Rogo's Head of Product Strib Walker described Claude as one of several frontier models that Rogo draws on inside it.